Priya maintains a booking tool for a tutoring company and needs a trustworthy list of the calls Zoom offers for appointment scheduling. She has seen paths copied around in blog posts and wants to know where a list actually came from.

The Zoom plugin, a partner-built Claude plugin in the GitHub repository anthropics/knowledge-work-plugins, has such a list in its rest-api skill: the file `references/scheduler.md`. It describes itself as the "Authoritative endpoint inventory for Scheduler." According to the file, it mirrors the official Zoom API Hub OpenAPI document for the Scheduler product area, and its methods and paths are generated from the `paths` object of that document. Priya can open `partner-built/zoom-plugin/skills/rest-api/references/scheduler.md` in the repository and read each operation's method, endpoint, summary and operation ID, grouped by tag.